Aisha is a product manager whose company ships Zoom meetings in a phone app, a desktop app and a new Unreal experience. While drafting a roadmap, she assumes all three teams can work from the same Zoom version number, and she asks an engineer whether that holds.

It did not hold in one recorded case. The Unreal versioning reference in the partner-built Zoom plugin for Claude found that, in its workspace snapshot, the Zoom Meeting SDK's Unreal wrapper package version was behind the current mobile and desktop package streams. The Unreal package it observed was `v6.1.5.43366`, for Unreal Engine `v5.4.3`. The finding belongs to that snapshot and describes the packages as they stood then.

Aisha asks each team for its actual package version. For the Unreal team, the reference also advises confirming that each needed wrapper API is available in both the C++ and Blueprint paths.